Citations, the Anthropic API feature announced on June 23, 2025, works from documents that the user supplies. The user adds source documents to the context window, the body of input given to the model. When the user then queries the model, Claude automatically cites the claims in its output that are inferred from those sources. At announcement the feature was available for the new Claude 3.5 Sonnet and Claude 3.5 Haiku.